A permitted tool call can still be a harmful one. Picture a support ticket whose text directs an agent to send your customer list to an address outside the company: the agent reads it, your permission policies approve the call, and the agent proceeds unhindered. To learn about cases like this on a self-hosted Claude Managed Agents server, turn on risk detection, which reports risky things that agents do.